**Q: Which transport and port does the test MCP server for Claude Platform tunnels use, and how is it run in Compose?**

It is a Python server using `streamable-http` on port 9000. For MCP tunnels (research preview), save it as `mcp-tunnel/hello_server.py`:

```python
from mcp.server import MCPServer

mcp = MCPServer("hello-server")


@mcp.tool()
def hello(name: str = "world") -> str:
    """Say hello to someone."""
    return f"Hello, {name}!"


if __name__ == "__main__":
    mcp.run(transport="streamable-http", host="0.0.0.0", port=9000, stateless_http=True)
```

Then append a service under `services:` in `docker-compose.yaml`. It installs the `mcp` package when it starts and runs the script from `/app`:

```yaml
  hello-mcp:
    image: python:3.13-slim
    working_dir: /app
    volumes:
      - ./hello_server.py:/app/hello_server.py:ro
    command: sh -c "pip install --quiet mcp && python hello_server.py"
    restart: unless-stopped
```

The server is optional and meant for testing when you have no MCP server available; its single tool, `hello`, returns a greeting.